A tech lead at a furniture retailer is about to put a shopping assistant in front of customers. Before launch she wants one list of the safety rules that are enforced in code, each with the module where it lives, so her team can check their build against it.

The commerce-trust-safety skill is that list. It ships in commerce-builder, a Claude Code plugin in Anthropic's `anthropics/commerce-agents` repository, and it describes the rules the reference shopping and merchant agents enforce in code. One group, titled "Refuse in the result, and keep the surface fixed", covers three things: how refusals are returned, how the tool list is set, and how the MCP servers bind.

She installs the plugin with:

```bash
claude plugin marketplace add anthropics/commerce-agents
claude plugin install commerce-builder@claude-commerce-agents
```

The skill loads when a conversation matches its description, for example when guarding a write tool.